An engineering manager would like production errors to arrive with a proposed fix attached, on the condition that a human looks at every change.

Managed Agents: Sentry Autofix, a quickstart in Anthropic's claude-quickstarts repository, follows that pattern. It fixes a production error by pull request, using Claude Managed Agents and the Sentry MCP server. A webhook drives one session per Sentry issue.

Within the session, the agent reads the stack trace and Seer's root cause analysis. It reproduces the bug with a failing test in a mounted GitHub repository, then pushes a branch. The last step belongs to the host, which opens the pull request through a custom tool so that a person reviews every fix. That review step is the manager's condition.